The `vaadin-frontend-design` skill is included in Vaadin Skills, a plugin in the Claude marketplace. It guides the agent in creating Vaadin 25 interfaces that are visually distinctive and polished and that go beyond default theme styling. One example of a user request that it is meant for is "make it look good".